**Three lines: the comment limit for non-public symbols**

Three lines is the most a comment may take up on a non-public symbol in the Anthropic SDK for PHP; a longer one is raised in review at the "Important" level. A comment that merely repeats what the code already says gets the same treatment. Both conditions appear in one rule of `REVIEW.md`, the file that holds review instructions for the anthropics/anthropic-sdk-php repository.